**Q: What are the caps on an outgoing HTTP request from a Claude Code mod? I'm posting a big payload to an endpoint that redirects a few times.**

Three limits apply to one `$.http.fetch` call on the way out:

- **Time:** 30 seconds for the whole call. Redirects and the body are included, so the clock doesn't restart at each hop.
- **Redirects:** the call follows at most 5.
- **Request body:** 4 MiB, counted in characters. A call with a larger body rejects.

For your case, check the payload's length in characters before sending it, and make sure the redirect chain is no longer than five hops and that everything finishes within 30 seconds. The response body has a separate 4 MiB limit.